One hundred percent of calls fail. A real-estate listing writer's trial of Claude Fable 5.2 on the Claude API returns a 400 `invalid_request_error` even for a one-line prompt, although the same workspace serves Claude Opus 5.5 normally. The organization operates under a legacy zero data retention arrangement, known as Legacy ZDR.

The arrangement is what blocks the calls, so editing the prompt won't help. Claude Fable 5.2 requires 30-day data retention. It isn't available under Legacy ZDR unless Anthropic expressly authorizes it. An organization or workspace under Legacy ZDR has two routes: enable 30-day retention for a workspace, or contact its Anthropic account team. One of these should happen before the model ID changes to `claude-fable-5-2`. Otherwise, every Claude API request to the model returns that 400 error.